**Q: I've been reading `decided_by: "user"` in Compliance API remote session messages as "a human sat there and clicked approve." Is that a safe reading?**

No, it claims more than the field does. On a Control block (`type: "control"`) with `subtype` `permission_response`, which is the answer to a request for permission to call a tool, `decided_by` says who answered. The value `user` means that the answer was sent from the session owner's signed-in Claude app, and that does not show that a person was present. The value `service` means Anthropic decided, and `none` means nobody answered. The field is null when the answerer is not known. The "Retrieve remote session messages" endpoint may add more values to `decided_by`.